Connecting Claude Code or Cowork to the Apollo MCP Server, the server from Apollo.io, does not require manual server setup or edits to config files. What remains for the user is installing a plugin and authenticating with an Apollo account. The server configuration happens automatically when that plugin, the Apollo plugin for Claude Code and Cowork, is installed.